Two voicemails, a text and a hallway conversation have piled up on one case, and a second-year law student can no longer remember which came first or what she promised to do after each.

In the Legal Clinic plugin for Claude, the `client-comms-log` skill logs each client communication. It accepts a call, email, text, letter, in-person meeting or voicemail. Entries go into a per-case record that is append-only, meaning new entries are added to what is already there. Each entry is dated and holds the direction of the communication, the medium, a summary and action items.

The student would log each voicemail, the text and the in-person conversation as dated entries for that case, with the action items capturing her follow-ups. The skill works alongside `/client-letter`, the plugin's skill for routine client correspondence.